**Checking a Claude Code session for expiring logins and MCP sign-in prompts**

When you want to know whether your login is close to expiring, or whether an MCP server is waiting for sign-in, Claude Code can list the current session's notifications for you. The command is `/notifications`. Two conditions decide whether you have it. Your Claude Code version must be v2.1.348 or newer, and the gradual rollout must have reached you. The `/` menu shows the command once it is available to you.